An asset manager reviews leases over several days and reports the findings to investors. Before trying a new lease tool, he asks how large its tool set is and whether anything in it is named for saving work, returning to it or exporting it.

CREparser Lease Abstraction, a connector in the Claude marketplace that summarizes leases into lease abstracts, lists 19 tools in total. Five of them are lease_save_template, lease_save_review, lease_load_review, lease_export and lease_account. The three closest to his question are lease_save_review, lease_load_review and lease_export. The other fourteen include tools such as lease_read_pdf, lease_show_abstract, loi_validate and consent_show. The listing presents all 19 by name only, so it doesn't state export formats or what a saved template or review contains.